**Null `Last_Activity_Time` on Zoho CRM leads (Small Business plugin)**

`Last_Activity_Time` is Zoho CRM's last-touch field, and `crm-of-record.md` in Anthropic's Small Business plugin warns that it can be null on every open lead while populated on every deal. Where that holds, the recency and engagement dimensions of lead scoring have nothing to rank on and the scores collapse. Skills are told to say the signals are empty rather than present the order as a ranking, and to lean on the mailbox cross-check.